An event planner keeps getting results from a noisy announcements channel when all she wants are venue discussions in her planning channel and in her private chats with one vendor contact. She needs to control where a search looks.

The slack-search skill from the partner-built Slack plugin in anthropics/knowledge-work-plugins lists four location filters for Slack:

```
in:channel-name     search within a specific channel
in:<#C123456>       search in a channel by ID
-in:channel-name    exclude a channel
in:<@U123456>       search in DMs with a user
```

The IDs `C123456` and `U123456` are placeholders for a real channel ID and user ID. The planner can limit a query to her planning channel by name or by ID, drop the announcements channel with the `-in:` form, and reach her direct messages (DMs) with the contact through that person's user ID.